**Q: Where do I set up thinking on a Claude API request? And once I have a setting that works, can I reuse it unchanged on every Claude model?**

On Claude Platform, the request field you want is named `thinking`. That field is where thinking gets configured. Reusing a setting unchanged is the risky part, because the effect of a given `thinking` value is determined by the model that receives it. Two Claude models handed the same value will not necessarily do the same thing with it. Treat the model and the `thinking` value as a pair: whenever you switch models, look up how the new model handles the value you send. Anthropic's Thinking configuration reference page lists this behavior for each model and value.